**Where do I configure alerts for one user's Claude Desktop SSH sessions?**

*I'm new to this. I have a script on the server that sends a notification. How do I make Claude call it?*

Register it as a hook, a command that the Claude Code engine runs on the host. Before the user starts the session, add this `hooks` key to the SSH user's `~/.claude/settings.json` on the host, replacing `/path/to/alert-user.sh` with your script's path:

```json
{
  "hooks": {
    "Notification": [
      {
        "matcher": "permission_prompt",
        "hooks": [{ "type": "command", "command": "/path/to/alert-user.sh" }]
      }
    ],
    "Stop": [
      { "hooks": [{ "type": "command", "command": "/path/to/alert-user.sh" }] }
    ],
    "StopFailure": [
      { "hooks": [{ "type": "command", "command": "/path/to/alert-user.sh" }] }
    ]
  }
}
```

Together these cover a waiting permission prompt, a finished turn, and an API error. The script should print nothing and exit with code 0. To test, have the user start a remote session on the host from Claude Desktop and send a message. The script runs when Claude finishes responding.